**Q: The evaluation harness is something the central platform team supplies to us, correct?**

Not in Anthropic's account. The article "Don't let infrastructure slow down your agent build" says the evaluation harness, which runs test cases against the agent and scores the results, is usually owned by the team building the agent. The week-one request is therefore for a person: a named engineer with time to build the runner and the first graders. The delay the article associates with this item is a lack of dedicated engineering bandwidth. Platform teams appear as usual owners of other items on the list, such as the MCP gateway and the agent runtime.